**So I read through a contractor's eval for our Claude API chatbot, and some of the choices look odd to me. I was going to give it a score out of ten. Good idea?**

Skip the score. An eval audit report exists to surface things worth a second look, and grading the author's work is not its purpose. The person who built the eval almost always has context that an outside auditor lacks: a constraint, a deadline or a deliberate trade-off. A choice that looks odd from outside may be justified by one of those.

Write your points as observations and suggestions instead. Phrases such as "Something worth looking at is..." or "you might consider..." work better than "this is wrong", because they leave the contractor room to supply what you could not see.